Two tool calls from one Claude response run at the same moment, and the second fails because the first had not finished the work it needed. Claude will send that call again on the following turn once it receives the failure. On the Claude API, the application passes along whatever error the tool naturally produced, as in this example with sample error text:

```json
{"type": "tool_result", "tool_use_id": "toolu_02", "is_error": true, "content": "File not found."}
```

The field that reports the failure is `is_error`, set to `true`.